**Primary thread or subagent thread: a side-by-side comparison**

A Claude Managed Agents session with async tools (beta, header `managed-agents-2026-04-01`) can have a primary thread and threads for subagents. On these threads, scripts make the agent's tool calls. An error is either a stop, after which scripts usually stay open, or an error at which the server ends the scripts and closes their calls. Below, `exhausted` refers to a `session.error` event whose `retry_status` has that type.

| Error | Primary thread | Subagent's thread |
| --- | --- | --- |
| `session.error` that ends the turn after a safety check by Anthropic | Scripts end | Scripts end |
| `exhausted` because the thread isn't allowed to run or to use its model | Scripts end | Scripts end |
| The Messages API can't accept an image, a document, a URL, or a file | Stop | Scripts end (`exhausted` error) |

The rows where scripts end are examples of such errors, not a complete list. The last row is the one in which the thread type changes the outcome, so check the thread before you interpret an error about rejected input.

Two more points belong in the comparison. On the primary thread, `model_request_failed_error` is a stop for both of its listed causes. Each cause is an `exhausted` error from a model request, so new calls can run and your next message leaves scripts open.

An `exhausted` error from outside a model request isn't limited to the primary thread. It can come while the server starts to run any thread again, including the moment right after your answer or message.